# Roles in the Move From Standalone Claude Design to Claude

On Team and Enterprise plans, moving work from claude.ai/design into Claude before December 14, 2026 involves several roles.

**The design system's owner** can move that design system, in the same way a project is moved, and remains its owner in Claude. The people it was shared with keep their access. One exception applies: with the HIPAA-ready configuration, design systems move only when an Owner or Primary Owner uses "Move everything."

**Organization owners** can move everything at once. They should also verify that artifacts (the form that designs take in Claude) and design systems are turned on, and set a default design system so that members get the most out of artifacts. Enterprise owners should look carefully, since design systems start out off on that plan.

**The Primary Owner** inherits any moved design system whose owner has left the organization.

**An Owner or Primary Owner** can share a design system with everyone if it didn't arrive that way. The title alone is not enough for someone else's work. When the Owner didn't create the design system, its creator must first invite that Owner through the Share dialog at the highest access level.

**Members moving projects** depend on settings above them. Artifacts must be on for the organization on both Team and Enterprise plans. On Enterprise plans with custom roles, the member's own role needs artifacts as well, so a member whose role lacks them can't move a project even when the organization has them on.